`x-api-key` handling changed in Claude Code 2.1.353 for one setup: requests that use `ANTHROPIC_AUTH_TOKEN` together with a custom `ANTHROPIC_BASE_URL`. On those requests, only three things set `x-api-key`, namely `ANTHROPIC_API_KEY`, `apiKeyHelper` or a custom header. Users whose proxy answers 401 should set one of the three.